The client-review component of Meeting Prep Agent, a Claude marketplace plugin, prepares for client review meetings. As the plugin's listing describes it, client-review pulls account data together into a concise, meeting-ready format. The preparation that it supplies consists of four things: a portfolio performance summary, an allocation analysis, talking points and action items.